All that a catering company's incident form collects is an email address, yet signing someone out of Claude requires a user ID. The developer's workaround is a hand-kept spreadsheet of IDs that goes stale.

The Claude Enterprise Admin API can look a member up by email. With the Python SDK and an Enterprise Admin API key that has the `read:members` scope:

```python
client = anthropic.Anthropic()

users = client.organization.users.list(email="departing@example.com")

for user in users:
    print(f"{user.id}: {user.email} ({user.role})")
```

Each result exposes `user.id`, `user.email` and `user.role`. The email match tolerates variants of the same address, so the tool should not act blindly on what comes back. Show the result to the operator, confirm that it is the right person, and only then pass `user.id` to the beta sign-out endpoint, `POST /v1/organizations/users/{user_id}/sign_out`.